**Briefing for a Legal Department: Claude for Legal Plugins and Litigation Reporting**

*What it is.* Claude for Legal is Anthropic's GitHub repository (anthropics/claude-for-legal) of agents, skills and data connectors for legal work. Its outputs are drafts for attorney review, and the attorney using a plugin remains responsible for the legal positions taken.

*What is available.* Twelve top-level plugins are registered in `.claude-plugin/marketplace.json`. Nine are practice areas: `commercial-legal`, `corporate-legal`, `employment-legal`, `privacy-legal`, `product-legal`, `regulatory-legal`, `ai-governance-legal`, `ip-legal` and `litigation-legal`. Two serve the learning side, `legal-clinic` and `law-student`, and `legal-builder-hub` handles community skills.

*Scope of four practice-area plugins.*
- `commercial-legal`: in-house review of vendor, NDA and SaaS agreements, plus renewals and escalations.
- `corporate-legal`: M&A diligence, closing checklists, board consents and entity compliance.
- `employment-legal`: hire and termination review, worker classification, leave and investigations.
- `privacy-legal`: data processing agreements (DPAs), data subject access requests (DSARs), privacy impact assessments (PIAs), privacy triage and policy monitoring.

*Litigation reporting.* The `litigation-legal` plugin has three agents for knowing where matters stand, each at a different zoom level. Matter Briefing (`/litigation-legal:matter-briefing`) goes deep on a single matter and is meant to be ready for a call with the general counsel (GC) or outside counsel. Portfolio Status (`/litigation-legal:portfolio-status`) looks across matters and reports risk distribution, upcoming deadlines and stale matters. Outside Counsel Status (`/litigation-legal:oc-status`) generates drafts of weekly status requests across the active portfolio.